After adding a backup attempt to its Claude API calls, a grant-writing tool sees almost no change in its slowest tasks. The technique is the hedged request, a second attempt started at a deadline, with the first finisher kept. It is expected to help mainly where slow tasks come from sampling variance, when one run happens to go long, or from stalls. The tool's slow tasks are different: they are full proposals that simply take a long time to write. When a task is slow because it is long, the second attempt is long too, so it gains little while still being paid for. The team should find out why its slow tasks are slow before choosing a lever, and hedge only operations that are safe to run twice.